# Troubleshooting: Delete Skill fails on Claude Platform on AWS

**Symptom.** A request to the Claude API's Delete Skill endpoint, sent through Claude Platform on AWS, returns an error instead of status 200.

**Check the error code first.** Open the response body and read `error.details.error_code`. Two values are listed for Delete Skill, `claude_code_key_creator_not_member` and `organization_on_hold`. HTTP status 400 accompanies both, so only the body separates them. If neither value is present, remember that any method of the Claude API can also return the general HTTP errors.

**Compare your command with a known-good request.** On Claude Platform on AWS the call is signed with SigV4, the AWS signature scheme that curl applies through `--aws-sigv4`:

```bash
curl https://aws-external-anthropic.$AWS_REGION.api.aws/v1/skills/$SKILL_ID \
    -X DELETE \
    -H 'anthropic-version: 2026-10-21' \
    --aws-sigv4 "aws:amz:$AWS_REGION:aws-external-anthropic" \
    --user "$AWS_ACCESS_KEY_ID:$AWS_SECRET_ACCESS_KEY" \
    -H "x-amz-security-token: $AWS_SESSION_TOKEN" \
    -H "anthropic-workspace-id: $ANTHROPIC_AWS_WORKSPACE_ID"
```

Go through the parts one at a time:

- `$AWS_REGION` appears twice, in the host name and in the `--aws-sigv4` value.
- `--user` joins the access key ID and the secret access key with a colon.
- The session token is carried by the `x-amz-security-token` header.
- The workspace ID is carried by the `anthropic-workspace-id` header.

**Verify the header names.** The Delete Skill endpoint lists two headers, `anthropic-version` and `anthropic-workspace-id`. Each is an optional string, and the AWS request above sends both of them, with `2026-10-21` as the version.